The media limit for Claude API requests that use the 1M token context window was raised on March 13, 2026. This limit caps how many images or PDF pages a single request can carry. It had been 100 and became 600. The higher figure applied to each request, and it came with a condition: the request had to be using the 1M token context window.